**`--startup-timeout-min`**

`--startup-timeout-min <n>` controls how long the Claude Code self-hosted runner waits on a child process that hasn't initialized before it releases the session's slot. The default is 15 minutes, and `0` disables the timeout. The variable `SELF_HOSTED_RUNNER_STARTUP_TIMEOUT_MS` is in milliseconds, so `"15"` there means 15 milliseconds. On v2.1.337 or later, if the idle limit from `--release-idle-session-min` comes first, the runner can apply it to a resumed session that loads with nothing to run. Self-hosted environments are in public beta on Team and Enterprise plans.

```
--startup-timeout-min 20
```